**A cleanup script deleted the wrong memory**

Recovery is possible as long as the memory store still retains a version holding the lost text. In Claude Managed Agents (memory stores are in beta), versions are immutable snapshots that outlast the deletion of their memory, though past ones might be deleted after 30 days. Fetch the snapshot you want and take its `content`. Since the parent memory is gone, update is the wrong call here. Send the text to the create endpoint, `POST /v1/memory_stores/{memory_store_id}/memories`.